Before any request is sent, a vending-machine restocking assistant crashes with an `IllegalArgumentException`. The developer had just given Claude a new Java class holding snack names and quantities:

```java
static class RestockMachine {
    public Map<String, Integer> quantities;
}

MessageCreateParams.builder()
    .addTool(RestockMachine.class); // throws IllegalArgumentException
```

The exception comes from local schema validation in the Anthropic Java SDK. On the beta `MessageCreateParams` builder, `addTool()` registers a class as a tool that Claude can call, and by default it also checks the JSON schema that the SDK derives from the class. Anything the check doesn't allow triggers `IllegalArgumentException`, and a `Map` field is one such thing, as is `minimum`. One remedy is to redesign the class without the disallowed element. The other is to pass `JsonSchemaLocalValidation.NO` as a second argument, which leaves the check for that tool to the Claude API.